A sales manager named Dmitri has moved to a customer support role, and the email drafts Claude writes for him still sound like sales pitches. He wants Claude for Outlook to forget his old tone.

He opens the add-in's settings and, under "Writing style", selects "Delete what Claude has learned about my writing". On that device, this deletes his writing style guide, scratchpad, saved edits to drafts, and draft preferences from `claude-mail-style`, the browser store that holds them. It also empties the Writing style field, including any text Dmitri typed there himself, so he should first copy anything he wants to keep.

Some things remain. Memory notes are not deleted. Neither are saved conversations, which can hold scratchpad text and proposed writing style changes from earlier messages. Anything already sent to the model endpoint cannot be deleted by this button.